An engineer at a small invoicing startup has never sent a request to QuickBooks from code and doesn't know which setup steps stand between him and a first call. The Intuit Developer plugin, listed in the Claude marketplace, addresses that gap. Its listing says that it guides users through the onboarding flow for a first QuickBooks API call.

The flow, as listed, includes nine parts: developer authentication, workspace selection, app setup, scope selection, OAuth setup, sandbox setup, API discovery, endpoint details and first request generation. Scopes are the permissions an app asks for, OAuth is the authorization standard, and a sandbox is a test environment. For the engineer, the guidance therefore covers authenticating as a developer, finding an API and its endpoint details, and generating the first request.